**`CLAUDE_CODE_FORK_SUBAGENT=0` and nested subagents**

With `CLAUDE_CODE_FORK_SUBAGENT=0` set, Claude Code 2.1.328 (November 19, 2026) made subagents wait by default for their own subagents. The change applied in `claude -p`, the Agent SDK, desktop and VS Code. Under the same setting, `claude -p` began counting a background subagent and the subagents it waits for against one 10-minute wait. Longer chains call for raising `CLAUDE_CODE_PRINT_BG_WAIT_CEILING_MS`.